Piano students play through a piece between messages to their practice coach, and diligent ones do it before every single message. The app's developer is considering small background calls to keep the lesson notes ready, but fears that heavy practicers would multiply the bill.

On the Claude API these calls are keep-alive requests: the unchanged prefix, resent with `max_tokens: 0` every 4 minutes so the 5-minute prompt cache doesn't expire. Anthropic's 20-issue triage tests showed only a small rise as pauses grew more frequent.

- **Claude Fable 5.1:** $2.29 USD per session with no pauses, $2.36 USD with 10% of turns paused, $2.62 USD with every turn paused 6 minutes.
- **Claude Fable 5.2:** $2.23, $2.29, and $2.50 USD on those schedules.

These figures cover 6-minute pauses. With 45-minute pauses, the 1-hour cache was cheaper on both models.